At a logistics company, Mateo keeps all warehouse supervisors' iPads in one Microsoft Intune device group and used it to push out Claude for Intune, the managed version of Claude for iOS available on the Enterprise plan. He planned to reuse that group for the app-protection policy.

That won't work. Installing the app on enrolled company-owned devices accepts user groups or device groups, but Intune app-protection policies can target only user groups. In the policy's Assignments tab, Mateo has to assign it to a user group containing every person who will use Claude for Intune. He should also review the policy's excluded groups and confirm that none of them removes a supervisor who needs the app. The check matters because Claude for Intune signs out any employee to whom no app-protection policy applies.